**Q: Writing a validator for hillclimb state files. How do I tell which version I'm looking at, and may I sort the arrays while normalizing?**

Read the top-level `schema` field. A version 2 state file for the hillclimb eval report in the Claude API skill carries this value:

```json
{ "schema": "hillclimb/v2" }
```

The snippet shows only the version marker. A renderable `state.json` also needs the `metrics`, `variants` and `examples` arrays. Don't sort them: arrays in this format preserve their order, and `variants` lists the baseline first. Your validator can also expect JSON as the format and `snake_case` field names throughout, such as `metrics_md`, `perf_fields` and `headline_metric`.